**Q: Two different handlers in my app are both named `find`: my own product-lookup tool and the one that comes with Claude's browser toolset. How does my code know which one Claude meant?**

Check two fields together. The browser use tool (`browser_toolset_20260801`) is a bundle of member tools, and every member call carries `"toolset_name": "browser"` next to its `name`. A custom tool declared in the same request is allowed to share a member's name, so `name` by itself can be ambiguous. Dispatch on the pair (`toolset_name`, `name`): a block whose toolset is `browser` and whose name is `find` goes to your browser automation, and a `find` block outside that toolset goes to your product lookup. Build the router this way from the start, even when no names overlap yet.